**Sticky routing: entry settings and `message_start`**

Sticky routing, in server-side fallback (Claude API, beta), sends a later request of a conversation directly to the fallback model that answered before. Two details follow from that. The request runs with the settings of that model's entry in `fallbacks`. And when the request streams, the routing has been applied before the stream opens, so the `message_start` event names the fallback model rather than the requested one.